Every morning a freelance developer opens Claude Code in a Node.js project and wishes the setup happened by itself: project context loaded, and a variable recording what kind of project this is.

The SessionStart hook event handles it. According to the hook-development skill in Anthropic's plugin-dev toolkit, SessionStart runs when a Claude Code session begins and is used to load context and set the environment. The skill's example uses a command hook, which executes a bash command:

```json
{
  "type": "command",
  "command": "bash ${CLAUDE_PLUGIN_ROOT}/scripts/load-context.sh"
}
```

SessionStart also has a special capability: it can persist environment variables. The script appends an export line to the file named by `$CLAUDE_ENV_FILE`:

```bash
echo "export PROJECT_TYPE=nodejs" >> "$CLAUDE_ENV_FILE"
```

That variable is for SessionStart only, so the developer cannot rely on it in hooks for other events. A complete example is in the skill's `examples/load-context.sh`.